`web_fetch_20260309` is the Claude Messages API web fetch tool version that adds `use_cache`, an optional parameter for bypassing cached content. `web_fetch_20260318` keeps `use_cache` and also offers `response_inclusion`, which controls how result blocks appear in the response after a completed `code_execution` call in the same turn consumed them. `web_fetch_20260209` has neither parameter. The example uses the version that carries both.

```json
{
  "type": "web_fetch_20260318",
  "name": "web_fetch",
  "use_cache": true,
  "response_inclusion": "full"
}
```